**Q: Where does `nesting deeper than 28000 levels is not supported` come from in a Claude Code mod?**

On Claude Code v2.1.299 or later, a 28,000-level nesting limit applies in three places:

- **A mods API call's arguments:** the call rejects with a message ending in that text.
- **A changed event passed to `next`:** `next` rejects with a message ending in that text. This applies outside `ui.render` and async generator hooks, such as one on `turn.step`.
- **A hook's return value:** the hook's result is refused, and the notice that reports it includes the text. This applies outside `ui.render`, `ui.resolve`, and async generator hooks.

How the message reached you shows which value to inspect. A rejection points to call arguments or a changed event, and a notice points to a return value.